The S&P Global Plugin and its skills need access to S&P Global data. The How to Use part of the plugin's README names two subscriptions that provide it: Capital IQ Pro or the S&P Global LLM-ready API. The LLM-ready API can be integrated into Claude or other applications through its MCP server, and the setup steps are at docs.kensho.com/llmreadyapi/mcp/third-party/claude.